**Recreated containers as proof on a Docker Compose tunnel host**

Creating a host's containers again, after the new certificate files were copied, qualifies that Docker Compose host of a Claude Enterprise MCP tunnel as no longer serving the old server certificate you supplied. It is the alternative to seeing `TLS certificate reloaded`, timed after the copy, in `docker compose logs --since 1h mcp-proxy`. The certificate authority (CA) replacement continues only when each host satisfies one of the two.